**Fixing server paths and variables without losing the edits**

Changes to the MCP config file can be overwritten if Claude Desktop on third-party (3P) is still open, so the order matters when correcting a path or filling in an environment variable after an import. Find the file first, quit the app, save the edits in a text editor, and then reopen Claude Desktop. The file is found with the **Edit config** button. That button is at **Settings > Developer**, or, where no **Developer** page exists, under **Local MCP servers** after clicking **Manage** next to **Extensions** in **Settings > Desktop app**.